**Q: New to this. I'm writing a Rust program that calls the Claude API, and I've heard Claude Code has a skill for API work. Will it help with Rust, or just hand me cURL commands?**

It helps with Rust as of Claude Code 2.1.352. The skill you heard about is `/claude-api`, and that release added Rust to it. In Rust projects, Claude now uses the Anthropic SDK for Rust instead of suggesting cURL, the command-line way of sending HTTP requests.

If you work in a Rust project with the `/claude-api` skill and want SDK-based code, use Claude Code 2.1.352 or later, since 2.1.352 is the version that made this switch.